Security Guidance is a plugin in the Claude marketplace that provides security review for Claude-generated code, warning about potential vulnerabilities when Claude edits files. Its marketplace listing showed 241,800 installs. That figure appeared on the plugin's page next to the install option and the link for viewing the plugin's source.